**Effort level comparison: inputs and measurements**

An effort level comparison on Claude Platform is a small test with one fixed input and one variable. The fixed input is the prompt, which stays identical throughout. The variable is Claude's effort level, and the prompt is sent once at every level. For each run the developer records the number of tokens and the elapsed time, then lines the results up to see how the levels differ in cost and speed. Anthropic's thinking examples include this test as "Comparing effort levels."